**URL mode elicitation keeps credentials away from the client**

URL mode elicitation in the Model Context Protocol (MCP), specification version 2026-07-28, directs a user to an external URL. Servers that call external APIs use it to collect sensitive information such as credentials or payment information. The information never passes through the LLM context, the MCP client or any intermediate MCP servers, which reduces the risk of exposure through client-side logging or other attack vectors. URL mode was introduced in the `2025-11-25` version, and its design may change in future protocol revisions.

```json
{
  "method": "elicitation/create",
  "params": {
    "mode": "url",
    "url": "https://mcp.example.com/ui/set_api_key",
    "message": "Please provide your API key to continue."
  }
}
```